**Q: If I link our Claude Console org to our Enterprise parent organization, we'll get one consolidated invoice, right?**

No, linking doesn't change billing. A parent organization in Claude handles identity and access and nothing else. Specifically, it covers domain verification, single sign-on (SSO) configuration and user provisioning. Billing, invoicing and usage tracking stay with each individual organization, and parent organization relationships have no effect on them. After you link the Claude Console organization to the parent of your Enterprise plan, the two organizations share domain verification and SSO settings, while each one's invoices and usage tracking continue to be handled at the level of that organization.